**Several advisor calls in one request each get the full cap**

If an executor model consults its advisor twice in one Messages API request under a 2048-token limit, each consult may use up to 2048 tokens; the two do not draw from a common pool. The limit cannot go lower than 1024, and a number greater than the advisor model's own output cap causes a 400 error. These rules govern the `max_tokens` field inside the definition of Claude Platform's beta advisor tool, type `advisor_20260301`.